Players of a board-game rules helper ask things like "Can I trade on someone else's turn?" and then watch an empty chat bubble. Each request to the Claude API opens with the same complete rulebook, and the developer wants the answer to start appearing sooner.

Prompt caching fits this symptom. The rulebook is a prefix: the unchanged opening part of the prompt. When a call reads that prefix from the cache, it skips reprocessing it, so time to first token (TTFT), the wait before the first piece of output arrives, drops. The gain comes on every call that reads the cache.

The developer places `cache_control` markers by following the prompt caching documentation, confirms the cache reads in the usage data, and times TTFT before and after. The number of seconds saved depends on the model, the workload, traffic load, time of day and the network.